Priority access is one of the key benefits of the Claude Max plan, Anthropic's paid plan for individuals who use Claude frequently. It means that Max subscribers are among the first to experience new models, new features and new products. The benefit comes in addition to usage limits that are higher than those of the Claude Pro plan.